**Reference: iterating over all sessions in each Claude SDK**

The official Claude client SDKs include an auto-paginating iterator. It fetches a page of a list, yields the items, and follows the response's `next_page` cursor to the next page without extra code. The table shows how to walk through every session of the beta Sessions API for Claude Managed Agents.

| Language | Expression |
| --- | --- |
| Python | `for session in client.beta.sessions.list()` |
| TypeScript | `for await (const session of client.beta.sessions.list())` |
| Go | `client.Beta.Sessions.ListAutoPaging()` |
| Java | `client.beta().sessions().list().autoPager()` |
| C# | `(await client.Beta.Sessions.List()).Paginate()` |
| PHP | `$client->beta->sessions->list()->pagingEachItem()` |
| Ruby | `client.beta.sessions.list.auto_paging_each` |

Python and TypeScript iterate over the list call directly. Go has a dedicated method, and Java, C#, PHP, and Ruby chain a paging call onto the list result.

**Direction.** All of these move forward only. Going back a page is a manual step: read `prev_page` from the response and supply it as the `page` parameter. The field is the cursor for the preceding page, it is `null` on page one, and `GET /v1/sessions` is the only endpoint that includes it.

**A second cursor scheme.** Not every Claude API list uses `page` and `next_page`. For the Message Batches API, the Models API, and several Admin API endpoints, requests carry `after_id` or `before_id`, and responses report `has_more`, `first_id`, and `last_id`. Code that reads pagination fields itself must match the scheme of the endpoint it calls.